**`usage.iterations` for serving-model analytics**

`usage.iterations`, found in the final usage record of a Claude API response, is the reliable per-turn check of which model served a turn. Applications that run Claude Fable 5 with fallback to Opus 4.8 should build their serving-model analytics from it. Analytics recorded against the requested model are wrong whenever a fallback is used, since the turn requested from Fable 5 was answered by Opus 4.8.